A pixel artist named Tobiah has inherited a half-finished RPG Maker MV game from a friend who moved on. He knows the editor's windows and menus well but has never written a script, and he worries that any help will arrive as programmer talk about files he cannot read. He also suspects the problems are scattered all over the project.

The Living World Kit Lite for RPG Maker plugin by oasis-b addresses both points, going by its listing. It covers events, switches, items, maps, the database and plugins of an RPG Maker MV or MZ project, so the scope reaches across those six parts of the game. The listing also says that Claude gives its explanations "in the words of the editor." For Tobiah, that means the findings and fixes use the vocabulary he already works with in RPG Maker.